Gareth runs marketing for a cycling shop and has half an hour to review the first version of his brand rules from Claude. He would like it to sound like the spring newsletter that everyone praised, and he has no time to check each line with equal care.

Two habits improve the draft of a brand skill (a reusable command such as /on-brand) in Claude Cowork. First, Gareth drops an example he likes, here the newsletter, into the working folder that holds his brand files, and Claude matches its structure and voice. Second, he adds this to the prompt:

```
flag anything you're not confident about
```

The flags tell him where to look first when he reviews the draft.